**Why should Anthropic believe an Azure subscription is ours, and what are we handing over to prove it?**

The proof comes from who can run the setup. When you link a cloud account so that your Anthropic programs can apply to Claude use there, a short setup runs in your cloud, and only someone who administers that AWS account, Google Cloud project, or Azure subscription can run it. A completed link therefore shows Anthropic that the account is yours. As for what you hand over, granting verification access gives Anthropic read access. That access differs by cloud, so what applies on Azure may not match AWS or Google Cloud. Your organization can remove it later.